`"additionalProperties": True` in a tool's `input_schema` makes the schema open-ended: the input is an object, but no property names are listed. The Claude Cookbook's JSON extraction recipe (April 3, 2024, Anthropic Python SDK) uses this form when the exact JSON object shape is not known up front, and relies on the prompt to tell Claude how to fill in the tool.

```python
tools = [
    {
        "name": "print_all_characteristics",
        "description": "Prints all characteristics which are provided.",
        "input_schema": {"type": "object", "additionalProperties": True},
    }
]
```